# How to handle a half-finished CA replacement during an MCP tunnel leak check

Suppose a token leaks on a Claude Enterprise MCP tunnel while a certificate authority (CA) replacement is still unfinished. The install was deployed with Kustomize through `kubectl apply`. The engineer must list the CAs that belong on the tunnel so the Owner can compare them with **Certificates**.

1. **Pick the instructions.** Installs deployed with `kubectl apply`, Kustomize included, or with Argo CD use the Helm instructions wherever the tool has none of its own.
2. **Print the CA fingerprint, and don't treat it as complete.** A proxy can use an old CA that the command doesn't print. The Owner helps with the additions below.
3. **Add the old fingerprint from your records** if a proxy, including one on an added host, might still serve the old server certificate. This applies to an unfinished replacement, a failed one, or a lost CA.
4. **Look at odd output.** When an install that has ever connected to this tunnel prints nothing, or prints a fingerprint that an Owner doesn't find under **Certificates**, the old fingerprint goes on the list too.
5. **Account for a rollback.** If you returned to the old CA and a proxy might still serve a certificate from the new one, add the new CA's fingerprint.
6. **Handle a missing record.** If one of the cases in steps 3 to 5 applies, a running proxy might still serve that CA, and you have no record of its fingerprint, the CA accounts for one certificate in the comparison. With all three true, the Owner revokes no certificate on the tunnel, contacts the Anthropic account team, and checks the tokens anyway.